`LIGHT` is the rate limit label that Zoom's OpenAPI description attaches to batch transcription jobs. As for file types, Zoom's docs call out `WAV`, `MP3`, `M4A` and `MP4` as audio and media formats. Both observations concern Zoom AI Services Scribe, and they were recorded as current constraints in the API reference that accompanies the scribe skill of the partner-built Zoom plugin in Anthropic's knowledge-work-plugins GitHub repository.